**Q: Could my `gcpAuthRefresh` script ask me to type a password into the terminal? And how long does it wait for me?**

A script that expects typed input won't work. `gcpAuthRefresh` is the Claude Code setting whose command renews expired GCP credentials for Google Cloud's Agent Platform (formerly Vertex AI). Claude Code displays what that command prints, but it has no way to pass interactive input to it. The good fit is a browser-based flow, where the CLI shows a URL and you finish signing in from your browser. As for the wait, you have three minutes: if authentication hasn't completed by then, the refresh command times out.